**An unrecorded number that favors another variant**

Midway through tuning a Claude-powered app, a quick side calculation may point to `v2` when the recorded scores point to `v3`. Recommending `v2` at that moment would rest on evidence that the user cannot see. `/claude-api hillclimb` requires the measurement to enter the record first. The runner's grader computes it for every row, earlier variants are graded again, and both the report and the status table are rebuilt. The new metric is declared in `_state.json`, under `metrics`.